**Two fallbacks when a self-clearing reminder isn't an option**

An application may want to remind Claude of something but be unable to use the beta feature that clears reminders after a turn. If the model accepts no system messages at all, the reminder becomes a text block inside the user message. If the model does accept them and only the header is missing, the application sends an ordinary system message and keeps it where it is, accepting that such reminders never expire and accumulate over time. The missing header in that second case is `mid-conversation-system-clear-at-2026-08-21`.